**`claude daemon stop --any`**

`claude daemon stop --any` stops the Claude Code supervisor, the process that hosts background sessions, and stops those sessions along with it. Adding `--keep-workers` leaves the background sessions running so the next supervisor can reconnect to them. A fresh supervisor starts the next time you run `claude agents` or `claude --bg`.

```bash
claude daemon stop --any
claude daemon stop --any --keep-workers
```